A volunteer who runs a community mapping library has just watched her most knowledgeable contributor take a new job and go quiet. With so few spare hours, she asks whether writing background material for an AI coding tool is worth the effort on an unpaid project.

Anthropic's article on Brendan MacLean's work with Claude Code on Skyline, the MacCoss Lab's open source protein analysis software, argues that it matters especially there. Building and maintaining a context layer, the recorded project knowledge that Claude draws on, carries particular weight for open source projects for three reasons. They have no onboarding budget, no institutional memory beyond what gets written down, and no guarantee that any contributor will still be around next year. MacLean's practical advice is to treat that context "like any other project artifact: version it, grow it, maintain it."